**Recipe: a per-minute token budget for a scheduled Claude Messages API job (Python)**

Use this recipe when a timer releases a backlog to the Messages API. Such a job can receive 429 errors while under its input and output tokens per minute rate limits (ITPM and OTPM), because a ramp limit caps how fast the organization's token usage on a model grows. A few seconds of bunched requests can be enough to trigger it.

```python
def is_ramp_error(body):
    details = body["error"].get("details") or {}
    return details.get("error_code") == "ramp_limit_exceeded"

def next_budget(budget, last_good, hit_ramp, step, rate_limit):
    if hit_ramp:
        return last_good
    return min(budget + step, rate_limit)
```

1. **Begin low.** Pick a small first budget and space requests evenly across each minute instead of sending the backlog together.
2. **Identify the error.** `is_ramp_error` inspects `error.details.error_code` in the body of a 429. The type alone is no help, since ramp limits and rate limits both report `rate_limit_error`.
3. **Pause.** Send no retry until at least the number of seconds in the `retry-after` header has passed.
4. **Hold, then climb.** Call `next_budget` once per minute. After a ramp error it returns `last_good`, a level at which requests succeeded. From there it adds one step per minute at most.
5. **Supply `step` as configuration.** The step is the amount by which usage may exceed its recent per-minute peak. It varies by model and can change. The error message usually states it, along with the current ramp limit and the rate limit, so log the message in full.

Keep one budget for input tokens and another for output tokens. Other traffic from the organization on the same model counts toward the ramp limit too.